Family groups such as Google Family Link and Apple Family Sharing can affect the age that the Claude mobile app's minimum age check relies on. If a user's Google account or Apple Account belongs to such a group, a parent or guardian may have set the age when the account was created. Reviewing or updating the account information may require the user to work with that parent or guardian.